# Code review: a script that edits a Claude Tag Bundle's repositories

The script under review calls Update Bundle Repositories, the Claude API beta endpoint that sets the GitHub repositories a Claude Tag Bundle grants Claude. `repositories` is the write list and `read_only_repositories` is the read-only list. The Bundle currently has write access to `acme/api` and read-only access to `acme/docs`. The author wants to add write access to `acme/web` and change nothing else.

```bash
curl https://api.anthropic.com/v1/organizations/claude_tag/bundles/$BUNDLE_ID/repositories \
    -H 'Content-Type: application/json' \
    -H 'anthropic-version: 2026-10-21' \
    -H 'anthropic-beta: experimental-claude-tag-2026-10-21' \
    -H "Authorization: Bearer $ANTHROPIC_API_KEY" \
    -d '{"read_only_repositories": null, "repositories": ["acme/web"]}'
```

**Comment 1: `null` clears the list.** The author uses `null` to mean "no change", but null and an empty list both clear a list. Only omitting the parameter keeps it unchanged. As written, the call removes read-only access to `acme/docs`.

**Comment 2: the write list is replaced.** Sending only `acme/web` drops `acme/api`, because the value is the whole list. The corrected body is:

```json
{"repositories": ["acme/api", "acme/web"]}
```

**Comment 3: concurrent runs.** Two jobs run this script against the same Bundle. When two updates arrive, the later one wins. A job that built its list before the other job's change can overwrite that change, so each run should build its list from a recent read and the two jobs should not overlap.

**Comment 4: the planned follow-up.** A TODO proposes promoting `acme/docs` to write access. That is a move from one list to the other, which requires both lists in the same request:

```json
{"read_only_repositories": [], "repositories": ["acme/api", "acme/web", "acme/docs"]}
```

Here the empty list is intended, since `acme/docs` was the only read-only entry.